**Q: Do I need to switch anything on before Claude can make a 3D design?**

Yes, one setting. For Claude to make a design with Claude 3D Builds (in beta on Pro, Max, and Ultra plans), the Cloud code execution and file creation setting has to be on. Open Settings > Capabilities and turn it on there. If you can't find a setting with that name, you may be seeing the updated Settings layout, where the same option is called Create and edit files. Both names refer to the one capability that Claude needs to produce the 3D model.